**Handing Claude a problem from inside a channel**

Tomás coordinates volunteers and deliveries for a food bank, and his team does most of its planning in Slack. When a scheduling tangle comes up in the logistics channel, he would like to pull Claude into the discussion and give it the job right there. He asks what has to be in place first.

Claude Tag in Slack does this, and two conditions come before it. A Claude organization Owner has to set it up, and Claude has to have been added to the channel in question. Once both are done, people in that channel, Tomás and his colleagues alike, can tag Claude into a problem and hand it work. The feature is available on Team and Enterprise plans, so the food bank's organization needs to be on one of those.